Someone building a desktop organizer for tabletop campaign notes wants Claude to amend files in a player's folder. He assumes the edits happen on a remote server and can't work out how the changed files would come back.

Claude Platform's text editor tool works differently. It is a client-side tool, meaning it runs in the developer's own environment. The app provides the tool, named `str_replace_based_edit_tool`, in a request to `/v1/messages`, the Messages API endpoint. It then performs Claude's `view`, `str_replace`, `create` and `insert` commands on the local folder and returns each outcome in a `tool_result`.

In data-handling terms, the text editor tool on `/v1/messages` is eligible for zero data retention. That eligibility is qualified: restrictions apply to Covered Models, so the developer should not read it as unconditional for whichever model the app calls.